Partway through a migration script, the errors begin. A podcast hosting service is looping over its existing shows' publishers to register each with Anthropic, and calls that succeeded earlier now fail with `429`. The developer wonders whether the account has hit a maximum number of customers.

It hasn't. On the Claude API, an organization can hold any number of user profiles, the per-customer records created with `POST /v1/user_profiles`. What is limited is the rate at which they are created. Going over that limit produces a `429` error with a `retry-after` header.

The step to take before a bulk registration is to contact the Anthropic account team, who can raise the limit for it. The script should also store each returned `uprof_` ID as it goes, since the create call isn't idempotent and repeating it for a publisher makes another profile.